**Our cost estimate came out low after adopting the advisor tool. What are we missing?**

*We multiply the `usage` totals by our executor's price, as we always have.*

You're missing the advisor's tokens entirely. Each call to the advisor tool (beta header `advisor-tool-2026-03-01`) runs as a separate sub-inference billed at the advisor model's rates, so its tokens are left out of the top-level totals. They appear only in `usage.iterations[]`, in entries like this:

```json
{
  "type": "advisor_message",
  "model": "claude-opus-5-6",
  "input_tokens": 823,
  "cache_read_input_tokens": 0,
  "cache_creation_input_tokens": 0,
  "output_tokens": 1612
}
```

Price `advisor_message` entries at the advisor model's rates. Entries with `type: "message"` are the executor's iterations and take the executor model's rates.